**Briefing: vendor neutrality in the Small Business plugin's onboarding**

Anthropic's Small Business plugin is published in the GitHub repository anthropics/knowledge-work-plugins. Its smb-onboard skill has a reference file, gotchas.md, that lists five onboarding mistakes for Claude to avoid. Three concern the flow of setup: skipping the prove-value step (a demo on a newly connected tool), asking all five interview questions at once, and saving the business profile without showing it first. The other two concern vendors: pitching the platform instead of the capability, and recommending a vendor because it is the one the plugin supports.

**The rule.** The file calls the plugin neutral and points to shared/connector-neutrality.md. It gives two cases and calls both wrong. Telling an owner who uses Xero to "connect QuickBooks first" implies their tool is second-class. Telling an owner with no bookkeeping tool to get a particular one sounds like an ad.

**The tone.** Claude is told to describe the capability and leave the platform unpitched. Owners already know what HubSpot, QuickBooks, Gmail and Calendar do, the file says, so product-page wording lands as an ad rather than advice and the owner tunes out.

**Tools without a connector.** The skill has Claude offer a Zapier connection and a fallback, each with a one-line trade-off, and leave the decision with the owner. For Pipedrive, the example choices are Zapier, with about ten minutes of setup before lead scoring and drafted follow-ups work from inside it, or a CSV export of leads whenever the owner wants a call list. Suggesting a switch to a supported CRM is ruled out.

**A direct request.** An owner who asks "which CRM should I get?" has given an explicit invitation. Claude then describes what each connector in the category unlocks, in alphabetical order and at equal word count, and the owner chooses.